Error handling precedes any use of the reply in the Go version of the Claude API quickstart. The program receives `message` and `err` together, tests `err != nil`, and hands a failure to `log.Fatal(err)`. Both values come from one call whose first argument is a context (`context.Background()`) and whose second is an `anthropic.MessageNewParams` value holding `Model`, `MaxTokens` and `Messages`. In the Anthropic Go SDK, that call is `client.Messages.New`.

```go
client := anthropic.NewClient()

params := anthropic.MessageNewParams{
	Model:     anthropic.ModelClaudeOpus5_6,
	MaxTokens: 1000,
	Messages: []anthropic.MessageParam{
		anthropic.NewUserMessage(anthropic.NewTextBlock("Why do leaves change color?")),
	},
}

message, err := client.Messages.New(context.Background(), params)
if err != nil {
	log.Fatal(err)
}
```